The Kanban board in the Canopy build plan is a horizontally scrolling container of columns that hold issue cards. That plan, stored in Anthropic's archived GitHub repository anthropics/riv2025-long-horizon-coding-agent-demo, describes a JIRA-like project management app called Canopy. It fixes each column's width at 300px and sets a 16px gap between columns. A board's default columns are "To Do", "In Progress", "In Review" and "Done", and the plan states that columns are configurable per board.